The bucket lives in a European AWS region, so that is where a developer at a museum audio-guide company opened CloudTrail to see Anthropic reaching it. She didn't find the role activity she was after and has started drafting a script to sweep every region.

The script isn't needed. For an Amazon S3 bucket used as customer-owned storage with Enterprise Frontier Safeguards (EFS, in beta on Claude Platform), the place to look is **Event history** in AWS CloudTrail in `us-east-2`, even if the bucket is in another region.

She switches CloudTrail to `us-east-2` and reviews the `AssumeRole` calls into the IAM roles that her setup created. Each should come from the Anthropic AWS account that her setup file named; the Claude Console's setup files name `804820989669`. Another caller is a reason to contact her Anthropic account team.